Embedding a Zoom SDK, that is the client runtime of the Meeting SDK or the Video SDK, is routed to the `meeting-sdk` or `video-sdk` skill in the Zoom plugin for Claude. Work centered on how Zoom Team Chat app cards and commands behave is chained with the `team-chat` skill instead. These directions to Claude are written in the routing guardrail of `rivet-sdk`, the plugin's reference skill for the server-side Zoom Rivet SDK.